commerce-builder is a Claude Code plugin kept in Anthropic's GitHub repository anthropics/commerce-agents. It contains six skills and four commands. They serve two jobs: building a new shopping agent or merchant agent on the packages in that repository, and bringing an agent that already exists onto those packages. In that repository, a shopping agent is one that a business embeds in its app for customers, and a merchant agent is one that the business's staff use to run the back office.